**Keeping web_fetch away from specific hosts**

Up to 64 domains, along with their subdomains, can be placed off limits to the web_fetch tool of a Managed Agents agent. The Anthropic Terraform provider exposes this on its `anthropic_beta_agent` resource as `web_fetch.blocked_domains`, a list of strings. Each string names only the host, as in "ads.example.com", and carries no scheme, port or path. A configuration with nothing to block drops the field entirely, because `[]` is rejected. The attribute is mutually exclusive with `allowed_domains`.

```terraform
configs = [{
  web_fetch = {
    enabled         = true
    blocked_domains = ["ads.example.com"]
  }
}]
```

This `configs` list is nested in `tools.agent_toolset_20260401`.